**Can I control the skills an MCP server gives Claude Code, or is it all or nothing?**

You can control them with permission rules. MCP skills are skills that a Model Context Protocol server provides alongside its tools, and Claude Code lets a rule do one of three things with them: block them (`deny`), show a prompt each time Claude loads one (`ask`), or skip the prompt (`allow`). In the terminal, add a rule by running:

```text
/permissions
```

A rule that covers all of one server's skills has the form `Skill(mcp__<server>__*)`, for example `Skill(mcp__docs__*)` for a server named `docs`. That form requires Claude Code v2.1.331 or later. The `allow` version must go in user or managed settings and doesn't work for connectors, `.mcp.json` servers, or plugin servers.